**`cache_creation_input_tokens` and its read counterpart in Claude responses**

`cache_creation_input_tokens` is the usage field in a Claude API response that counts new tokens being written to the prompt cache at cache breakpoints. Its partner, `cache_read_input_tokens`, counts tokens retrieved from the cache. Watching the pair is how the effectiveness of a caching strategy is monitored. In the Python SDK, where `response` is the result of `client.messages.create`, this line prints the usage data that contains them:

```python
print(response.usage.model_dump_json())
```